`tabs`, an array inside the `browser_state` block of the Claude API's browser use tool (`browser_toolset_20260801`), is a snapshot of all tabs open once a call has finished. It is never a list of differences. Entries describe a tab through `tab_id`, `title`, and `url`. The array may be empty, but if it holds anything, one entry and only one has `"active": true`:

```json
{
  "type": "browser_state",
  "tabs": [
    { "tab_id": "tab-1", "title": "Documentation", "url": "https://example.com/docs" },
    { "tab_id": "tab-2", "title": "Pricing", "url": "https://example.com/pricing", "active": true }
  ]
}
```